**What is Docsworth, and what does it add to Claude Code?**

Docsworth is a plugin listed in the Claude marketplace. Its listing describes what it provides as "Team-owned, verified engineering knowledge for Claude Code." According to that description, the knowledge belongs to the team and has been verified. The listing names two components that make up the plugin. One is an MCP (Model Context Protocol) server that cites only canonical pages that are still inside their review SLA. The other is a set of skills for drafting, updating and verifying runbooks through pull requests. These are the claims made in the Docsworth listing itself, which appears at claude.com/marketplace/plugins/docsworth.